Disable API Key, a beta organization endpoint of the Claude API, can be called from curl as a POST with an empty body:

```bash
curl https://api.anthropic.com/v1/organizations/api_keys/$API_KEY_ID/disable \
    -X POST \
    -H 'Content-Length: 0' \
    -H 'anthropic-version: 2026-10-21' \
    -H "Authorization: Bearer $ANTHROPIC_API_KEY"
```

Here `$API_KEY_ID` is the ID of the key to turn off, and `$ANTHROPIC_API_KEY` is the credential sent as a bearer token. The `Content-Length: 0` header marks the body as empty. Once disabled, the key stays off until it is enabled again.